**Keeping Claude Science's SSH link to Ubuntu in WSL working**

While Claude works on Ubuntu in Windows Subsystem for Linux (WSL) through a Claude Science SSH connection, the Ubuntu window has to remain running; minimizing it is fine. Following a restart, launch Ubuntu again. If Claude still fails to connect over SSH, the thing to verify is Ubuntu's address, which you see by running this command in the Ubuntu terminal:

```bash
hostname -I
```